Tomás teaches an evening programming class and wants every student's notebook ready for a lesson on checking Claude's tool calls, including checking email addresses. He needs one install line and a short block of imports to put on the board.

The setup from the Claude Cookbook recipe on Pydantic and tool use (published April 12, 2024) fits. It installs the Anthropic Python SDK, Pydantic, and Pydantic's `email` extra:

```python
%pip install anthropic pydantic 'pydantic[email]'
```

Next come the imports, the Claude API client and the model name:

```python
from anthropic import Anthropic
from pydantic import BaseModel, EmailStr, Field

client = Anthropic()
MODEL_NAME = "claude-opus-5-5"
```

Each Pydantic import has a job later in the recipe: `BaseModel` is the parent class of the schema models, `EmailStr` types the author's email field, and `Field` restricts a note's priority to the range 1 to 5.